Mei is letting the model write scripts against her logging server, and she has started typing wrapper functions by hand for each tool. With dozens of tools, that won't last.

In programmatic tool calling for the Model Context Protocol (MCP), where model-written code calls tools inside a sandbox, the first step is to generate that API automatically. The host reads each server's tool definitions and produces typed functions from each tool's arguments and its `outputSchema`. A TypeScript example:

```typescript
interface LogEntry {
  timestamp: string;
  message: string;
  level: string;
}

function logging_getLogs(input: {
  level: "error" | "warn" | "info";
  since: number;
}): Promise<{ entries: LogEntry[] }> {
  return mcp.callTool<{ entries: LogEntry[] }>("logging_getLogs", input);
}
```

The `outputSchema` is optional for servers. When a tool has one, the host can produce a precise return type such as `LogEntry`, so Mei's generator should use it wherever it is present.